Someone who is breastfeeding asks an application running Claude Sonnet 5.6 whether they can take a particular over-the-counter medicine. With the right system prompt, Claude's answer carries any breastfeeding warning for that product, for example label advice to check with a health professional before use. A pregnant person asking about their own use gets the pregnancy warning in the same way. This rule stands separately from the child-dosing guidance, and both live in the `<medical_guidance>` medication dosing block that Anthropic provides for Claude Sonnet 5.6.